**Why not to log out of Claude for Outlook over a model permission problem**

Logging out of Claude for Outlook erases saved Outlook conversations, and it fixes nothing when the real cause is a key or team that lacks permission to call the requested model. Some gateways signal that missing permission with HTTP 401. When the gateway or Microsoft Foundry resource returns that status, the chat pane error begins with "Your organization's gateway didn't allow this request (HTTP 401)." or "Your organization's Foundry setup didn't allow this request (HTTP 401)."